A kiosk at a botanical conservatory answers visitors' plant questions through Claude. One afternoon the screen sits on its spinner for far longer than anyone will wait, and the developer wonders when the Python code would have given up and what it would have thrown.

With no timeout configured, the Anthropic Python SDK for the Claude API allows a request 10 minutes. When the limit is hit, the SDK raises `anthropic.APITimeoutError`, and it retries according to `max_retries`, which defaults to 2. The kiosk can choose a shorter limit in seconds and catch the exception to show a fallback message:

```python
import anthropic

client = anthropic.Anthropic(timeout=20.0)
try:
    response = client.messages.create(
        model="claude-opus-5-6",
        max_tokens=1024,
        messages=[{"role": "user", "content": "How often does a fern need water?"}],
    )
except anthropic.APITimeoutError:
    print("Please try again.")
```